**Is it true that the report Audience Strategies made with Claude got picked up by government bodies?**

It is, according to Anthropic's case study on Audience Strategies. The Claude-assisted edition of the "State of Electronic Music" report, which was the current edition when the case study was written, had been directly cited in three local authority nightlife strategy documents. It had also been referenced in parliamentary discussions on cultural spaces. The case study describes this as a level of governmental engagement the team had never seen before. Audience Strategies produces the report each year with the Night Time Industries Association to document the UK's £2.4 billion electronic music sector for policymakers.